A home-renovation assistant holds long chats that begin with simple questions about paint and later turn to a complicated multi-week plan. The developer wants more reasoning for the planning turns only. So far she has kept one setting for the whole chat, fearing that a change would throw away the cached conversation and its cheaper reads.

Per-message effort on Claude Platform fits this case. Effort is the parameter that steers how much a model with adaptive thinking thinks, and on Claude Fable 5.1 it defaults to `high` on the Claude API. With per-message effort, a developer can change the effort level partway through a conversation without invalidating the prompt cache. The assistant can therefore use one level for paint questions and another for planning while the cache stays valid, with reads at $0.25 per million tokens on Claude Fable 5.1.